`daily-production-report`, a skill in Anthropic's claude-for-manufacturing plugin, receives four instructions from the worked example in the plugin's downtime record contract. The case is a diagnosed stoppage with `ended_at: null` (the machine is still down) and `diagnosis_state: advisory`. The report appends the record as a `downtime_events` row, leads its exceptions section with it, prices it as "unpriced so far" rather than zero minutes, and gives the leading cause along with its confidence and its `advisory` state, not as the established reason.